Claude Campus Ambassadors, Anthropic's program for student-led AI initiatives on campus, pays every selected ambassador a USD3,600 cash stipend, subject to program terms. The amount is the same across the undergraduate track, the grad track and the track for PhD students and postdocs. Applying costs nothing, and there is no fee to participate in the program either.